A voice assistant for a museum reads aloud the first item of each model reply. The shortcut assumes that the spoken answer always comes first, and after a move to Claude Opus 5.6 the developer finds something else in that position.

A Messages API response holds its output in `content`, an array of typed blocks. The answer lives in a `text` block, and that block can come after a `thinking` block. Claude Opus 5.6 has adaptive thinking always on, so position is an unreliable guide. Picking the block by its type works regardless of order. With the Python SDK:

```python
import anthropic

message = anthropic.Anthropic().messages.create(
    model="claude-opus-5-6",
    max_tokens=1024,
    messages=[{"role": "user", "content": "Describe Impressionism in two sentences."}],
)
print(next(block.text for block in message.content if block.type == "text"))
```

The expression returns the text of the first block whose `type` is `text`.